Launching a Cell Ranger pipeline does not have to involve a command-line tool or a web interface. A researcher can ask Claude in plain language to upload data, configure and start the pipeline, check on the status of the analysis, and download the results. Claude handles these requests once the 10x Genomics extension is installed in the Claude Desktop App and authenticated with a 10x Cloud Analysis account.